A tabletop-game companion runs very long storytelling sessions, so its developer inspects what each Claude model offers for managing context. The Python code already confirms that the model's feature information is present, yet it still crashes on an empty value one level further down.

Guarding the top level is not always enough. In the Claude Models API, some entries inside a model's `capabilities` object can themselves be `None`, and `context_management.compact_20260112` is one of them. Code that reads such an entry needs its own test:

```python
m = client.models.retrieve("claude-opus-4-8")

if caps := m.capabilities:
    caps.context_management.supported
    compact = caps.context_management.compact_20260112
    if compact is None:
        print("entry not present")
```

There are two separate checks in this Python SDK example. The outer one handles `capabilities` being `None` as a whole, and the inner one handles a single nested entry being `None`.